The head of learning at a hospital network has enrolled several departments in data skills training. Her director asks whether staff are actually using it, and she also needs to reshuffle who belongs to which group.

Both jobs fall under the team admin side of the DataCamp plugin for Claude. Team admin is locked until the user authenticates, unlike the plugin's catalog search, which works with no sign-in. After she authenticates, the plugin lets her manage groups, members, and assignments. It also lets her run live reporting on progress, engagement, and adoption, which the listing presents as a way to track how learning is landing across an organization. For her director's question, she would authenticate first and then run that reporting. The membership changes come under the same authenticated access.